**Why a two-replica CMA dispatcher fails its checks**

Scaling the dispatcher for a CMA environment to two replicas, or choosing a rollout strategy other than `Recreate`, fails validation: the Deployment needs `replicas: 1` with `Recreate`. Validation also fails when the environment key cannot complete `work/stats`, or when SubjectAccessReviews show the dispatcher's ServiceAccount lacking a required verb. Permission to create TokenReviews counts among the requirements only on the claim path (SandboxClaims), not on the direct path (Sandboxes created by the dispatcher). These are preflight checks of `cma-dispatcher`.